An approval request in Claude Duet (research preview) is the message that the agent sends when it checks in before an important action, like sending an email or making a purchase. Claude Duet shows what it is about to do and waits for the person's approval. If the person can't approve right away, Claude Duet finishes the rest of the task and brings the approval back later. It doesn't ask before every important action; a task that the person has scheduled, for example, may run without a request.